**Claude profiles for Team and Enterprise members: questions and answers**

Claude profiles and usernames are in beta on Ultra plans. Belonging to a Team or Enterprise organization affects several parts of the feature.

*Which account should I be signed in to when I create a profile?*
Use the account that should keep the username. At claude.ai, click your initials or name in the lower left corner, select "Create Claude profile," and confirm that the email shown is the right one before entering a username. A name, bio, and links are optional, as is turning on Public profile if the account can have one. You finish by reading and agreeing to the terms.

*Why can't I find the option to create a profile?*
An organization you belong to may not support usernames, or your plan may not. The same explanation applies if you see that your account can't choose a username right now. When you're prompted to switch to your personal account, do so and retry.

*Where is the control for making my profile public?*
Profiles start private unless you choose to make them public. Click your initials or name, click "Profile," select "Private" or "Public," and turn Public profile on or off. Organization members who see neither label should click the globe icon first or switch to their personal account. Without a Pro, Max, or Ultra plan, the option may be absent, and it isn't offered in all regions.

*Why can I change only my bio and photo?*
That limit may apply when Team or Enterprise is your only paid plan. Edits start from "Edit" or the pencil icon on your profile and end with "Save."

*Can people in my organization see anything while my profile is private?*
They may see your username, account name, photo, and artifacts you've shared in the organization.